Every Sunday, Mr. Okafor copies his state's math standards from a PDF and pastes them into a chat so that his seventh-grade lesson drafts line up with what he has to teach. He also keeps a handwritten chart of which skills build on which.

His US K-12 district has set up a Claude for Teachers organization, which comes with two things aimed at teaching work. One is the K-12 teaching plugin. The other is the Learning Commons connector, which provides state standards, the underlying learning components and progressions, and high-quality curricula. That covers the kind of material he has been gathering by hand.

Admins choose which features, models, and connectors are enabled, and no connectors are on by default. Mr. Okafor should ask his district's admin to turn on the Learning Commons connector in Organization settings.